# Troubleshooting Claude Tag in Slack: missed posts and missing routines

Claude Tag is Claude in Slack, summoned with `@Claude`. The entries below cover cases where it seems to skip something.

## Claude didn't answer an untagged post

Claude picks up posts without a mention when it judges that a reply is warranted, so an answer isn't guaranteed. You can influence that judgment by saving a rule to channel memory, the set of things Claude remembers for a channel:

```text
@Claude remember for this channel: treat every top-level post as a task and pick it up without waiting for a mention.
```

Claude weighs this rule when it decides, so teammates don't have to remember to tag it on posts with a concrete ask. Even with the rule saved, Claude may not respond in two situations: the post doesn't specify a need, or a teammate has already claimed the task.

## Claude has stopped reading the channel

Mention `@Claude` in the channel. Claude replies to the mention and begins reading the channel again.

## The list of routines looks incomplete

Routines are the scheduled jobs that Claude runs in a channel. You can ask about them in plain language:

```text
@Claude what routines do you have set up in this channel?
```

From inside a thread, that question leads Claude to list the thread's routines first, and it may omit the rest of the channel's. Send this in the thread instead:

```text
@Claude !scheduled
```

A full list matters because schedules are channel state, and a colleague may have created one already. Checking first keeps you from adding a duplicate digest.